**Handover note: three deployments of one C# Claude application**

You are inheriting a .NET ticket summarizer that calls Claude through the official `Anthropic` C# SDK. It runs in three places: two on Amazon Bedrock and one on Microsoft Foundry. Platform support in this SDK comes as separate NuGet packages, so the solution references `Anthropic.Bedrock` and `Anthropic.Foundry`.

Both Bedrock deployments share a package but not a client, because the client depends on the endpoint.

| Deployment | Package | Client | What it accepts |
| --- | --- | --- | --- |
| Bedrock, `bedrock-runtime` endpoint (`InvokeModel` API) | `Anthropic.Bedrock` | `AnthropicBedrockClient` | `AnthropicBedrockCredentialsHelper.FromEnv()` or explicit credentials |
| Bedrock, `bedrock-mantle` endpoint | `Anthropic.Bedrock` | `AnthropicBedrockMantleClient` | An optional `MantleAwsClientOptions` config object |
| Microsoft Foundry | `Anthropic.Foundry` | `AnthropicFoundryClient` | `DefaultAnthropicFoundryCredentials.FromEnv()` or explicit credentials |

Take care with the two `FromEnv()` methods. They have the same method name and live on different classes, one for the `bedrock-runtime` client and one for the Foundry client.

If a fourth deployment is requested, three more packages exist. `Anthropic.Aws` covers Claude Platform on AWS and is available in beta; it is a separate package from the Bedrock one, although both concern AWS. `Anthropic.Vertex` covers Claude Models on Google Cloud (Google managed). `Anthropic.GoogleCloud` covers Claude Models on Google Cloud (Anthropic managed), and its client is in beta.